A design-software company has an onboarding script that adds each new engineer to its Claude Console organization. The script authenticates with an API key and worked through December 2026. In mid-January 2027 the invitation step stops working, although nobody has touched the code.

The likely cause is a Claude Platform change dated January 7, 2027: sensitive actions are blocked for API keys by default. In a Claude Console organization, API keys can by default no longer perform sensitive actions, and inviting members is one of them.

The developer should read the symptom as the new default behavior for API keys before hunting for a bug in the script. Inviting members is only one example of a sensitive action, so it is worth reviewing other scripts that manage the organization with an API key.